Noor's list of Claude Code sessions has grown to a dozen rows, each tied to a git worktree, a separate working folder for the same repository. She wants to tidy up, but she renamed a few branches along the way and isn't sure she pushed everything. So far she has inspected each folder by hand before removing it.

Ctrl+X in agent view, Claude Code's list of sessions, handles this cleanup. Version 2.1.208, released July 14, 2026, changed it in several ways. Ctrl+X deletes worktrees whose branch was renamed. It never destroys unpushed commits. When a worktree is kept, its session row stays in the list. And a worktree name that gets reused resets to the current base.

Noor confirms 2.1.208 or later with `claude --version`, then presses Ctrl+X on the sessions she has finished with.